**Three-valued logic (Claude Cookbook content moderation engine)**

Three-valued logic lets a condition come out true, false or unknown. The rule engine in the Claude Cookbook guide "Content policy enforcement with Claude" evaluates missing or null values to unknown and propagates that result through the condition tree the way SQL propagates nulls. The practical effect is on the verdict: a rule that would fire but can't be confirmed yields `needs_review`, so the engine does not issue a confident decision on a value that it lacks.